**I thought MCP was the only way Claude Managed Agents could reach outside systems. Is that so?**

It isn't. Claude Managed Agents connect to external systems in three ways: direct API calls, CLIs and MCP. A CLI integration means that the agent drives an existing command-line tool directly through a shell, and Anthropic describes this as a fast, lightweight integration path. The routes can sit side by side. Notion, for instance, rolled out the Notion CLI alongside its MCP tools and calls the CLI complementary to them. For CLIs that need an API key, environment variables in vaults, announced in public beta, supply the authentication.